**`archived_at`, `created_at` and `updated_at` on a vault**

`archived_at` in a `BetaManagedAgentsVault` object records the date-time when the vault was archived, and it is null if the vault is not archived. `created_at` and `updated_at` are timestamps in RFC 3339 format. A vault is the Claude API Managed Agents beta resource that stores credentials for agents during sessions. The response for a newly created vault shows these values:

```json
{
  "archived_at": null,
  "created_at": "2026-03-15T10:00:00Z",
  "updated_at": "2026-03-15T10:00:00Z"
}
```